A budget analyst attaches a single workbook to a conversation in Claude Desktop on Claude for Government, then keeps editing the original in another window. She has two questions: can code that Claude runs in the sandbox overwrite the attachment, and is Claude looking at a frozen snapshot?

Files attached individually to a conversation are copied or hard-linked into a per-conversation uploads directory and mounted read-only in the sandbox, the local virtual machine where Claude's code runs. Read-only mounting answers the first question: sandbox code can read the attachment but not write to it.

The second answer depends on the filesystem. A hard link is a second name for the same file on disk. Where the filesystem hard-links, edits to the original while the conversation is open can be visible to the conversation. She should not count on a snapshot, and she can hold her edits if the numbers must stay fixed.